**Q: Why does Claude's prompt caching accept cache control on the final block inside my `tool_result.content` but reject it on the first one?**

You are seeing a backward compatibility rule. On May 1, 2025, the Claude API started requiring cache control to be specified directly in the parent `content` block of `tool_result` and `document.source`.

To keep older requests working, the API treated one nested position specially: if it detected cache control on the last block in `tool_result.content` or `document.source.content`, it automatically applied that cache control to the parent block instead. Cache control on any other block inside those two lists resulted in a validation error. That explains why your final block passes and your first block fails. Move the cache control up to the parent block.